One plain-text file, read by every skill in the plugin, records an IP practice's practice-area mix, jurisdiction footprint, enforcement posture and approvers, and users are told "Everything you answer can be changed later." Per-matter clearance and triage memos, a portfolio register tracking renewal deadlines, and a practice profile with the brand watch list, approval chain and cease-and-desist (C&D) triggers are what the plugin keeps. That account comes from the orientation Claude gives after a user picks quick or full setup in the `cold-start-interview` skill of ip-legal, part of anthropics/claude-for-legal.